**Planning a cost-cutting project for our Claude API app. Should orchestrator-plus-workers be the first experiment?**

It should be the last one, and you will probably skip it. In an eval-driven cost-reduction search, where you lower cost at equal or better quality and measure quality on an eval, multi-model topologies (teams of models sharing a task) are Step 6, the final lever. The earlier steps include checking cache health, walking model and effort combinations, tuning the prompt on the frozen model, re-probing one cheaper configuration and running a joint confirm. A topology is considered only after a task-shape preflight, meaning a check that your task matches one of the few documented exceptions. For most tasks, the expected outcome is that no team of models is worth adopting.